**Design note: Claude Tag habits as a team matter**

"Introduction to Claude Tag," a course on Claude Academy, finishes with a lesson on reviewing your team's habits. Its tool is a checklist, used once the course is over, that walks through the habits one at a time for a single channel where the team works with Claude.

The lesson's central idea is ownership. Habits for working with Claude are the team's, not one person's. Two practices follow: the team checks the habits together, and it writes the outcome down where Claude can read it. The checklist reflects the same idea, since each tick records something that you and your team already do with Claude in the channel. The review accepts gaps, and it is fine if some habits have not been reached yet.

The practice has a concrete finish line. By the end, the checklist has been answered for one channel, and a message to Claude that gets the first gap started has been posted there.

Shared ownership still leaves room for particular roles, and the lesson names follow-up steps for two of them. A team lead is pointed to another course, "Building Effective Human-Agent Teams." The person who sets Claude Tag up for the team's channels is pointed to two jobs: customizing Claude Tag for the workspace and connecting the team's tools to it. For anyone on the team, the lesson lists tasks to try with Claude Tag in the workspace, best practices for working with Claude Tag, and use cases by channel type.